**I just took over a Display & Video 360 setup from a colleague and honestly have no clear picture of who can see or approve what. Does the Automations.app plugin for Claude have a skill for that?**

It does. The Display & Video 360 Skills - Automations.app plugin, listed in the Claude marketplace, includes a skill called `dv360-account-access`. According to the plugin's listing, that skill audits five things in Google Display & Video 360 (DV360): account access, user roles, advertiser IDs, report permissions and approval boundaries. For your situation, user roles and report permissions speak to who can see what, and approval boundaries speak to who can sign off. It is one of the 12 AI agent skills that the plugin provides for DV360.